Plugins declared with relative paths fail when their Claude Code marketplace is served from a plain URL. The cause is that nothing beyond `marketplace.json` is downloaded from that server, so the relative paths are never fetched. There are two fixes: move to a Git-based marketplace and keep the relative paths, or give each plugin a different plugin source, for example an archive URL, even one on the same host. This limit applies to marketplaces of the `url` source type.